Samuel has vectors stored for a set of product manuals and now needs the step that takes a customer's question and returns the closest passages, best first.

The `search(query, k=20)` method of `VectorDB`, from the Claude Cookbook's Contextual Retrieval guide (September 2024, Python), does exactly that. It embeds the query with Voyage AI's `voyage-2` model, then scores and ranks the stored chunks:

```python
if not self.embeddings:
    raise ValueError("No data loaded in the vector database.")
similarities = np.dot(self.embeddings, query_embedding)
top_indices = np.argsort(similarities)[::-1][:k]
```

`np.dot` produces one score per chunk, and reversing the `np.argsort` order puts the highest scores first before the top k are kept. The default k is 20. The method returns a list of dictionaries, each holding `metadata` for the chunk and its `similarity` as a float. Samuel must load data before searching, because an empty database raises a `ValueError`.